**Q: What shape does the body take when I feed `ant beta:sessions:events send` from stdin? Trying to kick off a Claude Managed Agents session from a terminal.**

The Anthropic CLI (`ant`) accepts YAML on stdin for this beta command, and a heredoc is a convenient way to supply it. The top-level key is `events:`, which holds a list. A kickoff entry, the first message that starts the agent working, has `type: user.message` and a `content` list containing a text block:

```sh
ant beta:sessions:events send --session-id "$SID" <<'YAML'
events:
  - type: user.message
    content:
      - type: text
        text: Summarize the repo README
YAML
```

The session ID goes in the `--session-id` flag rather than in the body. If you plan to watch the reply with `ant beta:sessions:events stream`, open that stream before you send, since it delivers only events emitted after it opens.